**My app unlocks different tools at different stages of a chat. What's the basic pattern for that with Claude if I want caching to keep working?**

Use mid-conversation tool changes in the Claude Messages API. First, declare the full tool set in `tools` up front and leave that array unchanged. Then control availability from inside the conversation: a `tool_addition` block offers a tool, and a `tool_removal` block withdraws one. Both go in a `role: "system"` message.

```json
{
  "role": "system",
  "content": [
    {"type": "tool_addition", "tool": {"type": "tool_reference", "name": "get_weather"}}
  ]
}
```

This is a beta on models that support mid-conversation system messages, such as `claude-opus-5-6`. Send the `inline-tools-2026-09-15` header, or `mid-conversation-tool-changes-2026-07-01` where only that one is accepted.